**How should each wallet card be laid out in the TRES vs DeBank report?**

The tres-asset-balance-validation skill, part of the TRES Finance plugin for Claude Code, requires every wallet card in its discrepancy report to have two distinct sections. The DeFi Positions section goes at the top. It is a dedicated box with a dark purple background (`#1a1033`) and a purple border (`#7c3aed`), and it holds all position-related rows, meaning the underlying tokens of LP, staking and lending positions. Below it sits the regular tokens table, which holds the standard rows comparing token balances in TRES Finance with those DeBank reports. The skill marks this layout as critical and says the positions box must appear before the regular token table.